**How to build a morning routine around `/standup`**

These steps use the `/standup` skill from the Engineering plugin in Anthropic's knowledge-work-plugins repository. The plugin is designed primarily for Cowork, Anthropic's agentic desktop application, and works in Claude Code too.

1. Install the plugin with the commands from its README:

```bash
claude plugin marketplace add anthropics/knowledge-work-plugins
claude plugin install engineering@knowledge-work-plugins
```

2. Choose how to supply input. If your tools are connected, type `/standup` and let Claude gather everything automatically. You can instead describe your work in a sentence, covering what you worked on, the PRs (pull requests) you reviewed and anything blocking you.

3. Read what was gathered. With a source control connector available, the skill has Claude pull your recent commits and the PRs you opened, reviewed or merged, with a high-level summary of the code changes. With a chat connector available, it has Claude look through conversations for relevant discussions and decisions and flag any threads awaiting your response.

4. Add context. After the update is generated, the skill advises adding any nuance about blockers or priorities.

5. Ask for the format you share in. The skill invites you to request a version for Slack, email or your team's standup tool.

6. Repeat daily. The skill's first tip reads: "Run it every morning — Build a habit and never scramble for standup notes."